**Filling in a nested key versus collapsing the object**

Two kinds of absence need separate handling when rebuilding an entry (leaf) for the beta Access Transparency transparency log of the Claude Compliance API. If an event's resource object has `type` and `id` only, the leaf adds `"parent":null`, which is that key's only possible value. If the whole object is missing or `null`, as on many access events, the leaf stores a single `null` instead of an object filled with nulls. The object with `type` and an always-`null` `email_address` collapses the same way. These two objects are `resource_details` and `actor`, and neither takes any further keys.